**What do `scan_pending` and `scan_failed` mean when promoting?**

*My promote step on the Claude Enterprise Plugins API sometimes gets a 409, sometimes a 400.*

With content scanning on for your organization, the version's `content_scan` decides both whether you can serve it and whether members get the plugin while it is served.

| `content_scan` | Withheld? | Request to serve it |
| --- | --- | --- |
| `null` (never scanned) | No | Allowed |
| `completed`, `assessment` `pass` or `warn` | No | Allowed |
| `processing` | Yes | `409 scan_pending` |
| `completed`, `assessment` `fail` or `unknown` | Yes | `400 scan_failed` |
| `errored`, `reason` other than `scan_unavailable` | Yes | `400 scan_failed` |

Your 409 means the scan is still running. `errored` with `reason` `scan_unavailable` is handled separately: the request checks the scan again, and can also return `400 scan_failed` if the scan could not run.